**How do I disable tools for one turn without wrecking thinking blocks? I normally just delete the `tools` array.**

Keep `tools` as it is and set `tool_choice` instead:

```json
{"tool_choice": {"type": "none"}}
```

With preserved thinking on the Claude API, replayed thinking blocks go through a prefix check that compares the conversation before them, and the tool set is part of that comparison. `tool_choice` is outside the compared prefix, so changing it turns tool use off without counting as an edit. Never remove `tools` for this purpose. The rule matters especially in a library, proxy or gateway, where users would have no view of the removal.